**Bucket, key and roles all exist in AWS now. How does Anthropic find out about them?**

You connect the Amazon S3 bucket in the Claude Console, where an Organization Admin does this step for Enterprise Frontier Safeguards (EFS, in beta) customer-owned storage. Sign in to the Anthropic organization whose workspaces will use the bucket, because the IAM roles accept only that organization's ID.

Open the **Data retention** page and select **Organization** at the top. Under **Storage destinations**, click **Finish setup** if you already started the dialog, as you would have done to get the setup file. **Connect storage** begins a new one. The storage destination listed there is the Claude Console's record of your bucket.